The Compliance API gives compliance and security teams one interface for Claude chats, Claude Cowork sessions, and Claude Code sessions. Session content and metadata from Cowork and Claude Code are pulled through the same interface these teams already use for chats. Anthropic's August 11, 2026 announcement described the new session endpoints as additive, meaning that nothing changes about the data an organization already pulls from the API.